Sometimes Claude should have a custom tool's complete schema from the start instead of fetching it on demand. The Claude Agent SDK's tool search is enabled by default and defers such schemas, initially showing just a compact list of tool names. TypeScript developers can keep the full schema in the initial prompt by passing `alwaysLoad: true`, either in the options object of `createSdkMcpServer()` or in the `extras` argument of `tool()`.